Looking for a log entry that marks the moment Inference hooks enforcement came back by itself will turn up nothing: a Claude Enterprise organization's Activity Feed omits the circuit breaker's automatic recovery, whichever mode is set. Entries for individual requests are also absent for the whole time the breaker is tripped. What documents that window is the single trip activity, `inference_hooks_circuit_breaker_tripped`, which is recorded when the organization has the Compliance API enabled.